# A Conversation on a Thread, Request by Request, in the Claude Beta Messages API

In the Claude API's beta Messages endpoint, `POST /v1/messages`, a Thread is conversation state held by the server. The type that controls it, `BetaMessageThreadParam`, is either `BetaThreadCreateParams` or `BetaThreadContinueParams`. The sequence below follows one conversation through both forms.

**Request 1.** The client sends its opening messages. A message is a `BetaMessageParam`, which can be a `BetaUserMessageParam`, a `BetaAssistantMessageParam` or a `BetaSystemMessageParam`. The request also carries the create form of the Thread parameter:

```json
{"type": "create"}
```

This value asks the server to hold the state of the conversation.

**Response 1.** The reply has the same shape as a reply without a Thread, since Threads leave the response shape unchanged. Its `id` is the identifier under which the server holds the state, so the client saves it.

**Request 2.** For the next turn, the client switches to the continue form and names the earlier response:

```json
{"type": "continue", "previous_message_id": "<id of the previous response>"}
```

The server resumes from that response. The client sends only the messages of the new turn and leaves out the history from Request 1.

**Response 2.** The shape is again unchanged, so whatever code parsed the first response can parse this one.

Across the sequence, the only Thread-specific things the client tracks are which form to send, `"create"` or `"continue"`, and which previous response to resume from.